A concert-finder bot lets Claude look up tour dates on the web. Its developer set every reusable block to be kept for an hour, yet the usage logs keep listing short-lived writes under `ephemeral_5m_input_tokens`. A search of the code finds no place that asks for five minutes, and the developer suspects a bug.

The writes are expected behavior of Claude prompt caching. Server tools such as web search have their results cached automatically, so using them can produce `ephemeral_5m_input_tokens` writes that the request never asked for. That field sits in the `cache_creation` object of the Claude API response's `usage`, next to `ephemeral_1h_input_tokens`, where writes made with `"ttl": "1h"` appear. Both values add up to `cache_creation_input_tokens`. The developer can check whether the unexpected 5-minute writes line up with requests in which a web search ran, and leave the `cache_control` settings as they are.